**Q: I run IT support, and I assumed the Claude Enterprise rollout kit was just emails for end users. Is anything in there for my team?**

Two pieces of the Claude Enterprise end-user rollout kit on Claude Academy are aimed at the people running the move to unified Claude, the combined chat and Cowork experience. The rollout plan template is for admins and IT, and you use it when planning the pilot and the org-wide rollout. The IT helpdesk cheat sheet is for your internal support team, and its moment is before the pilot starts.

Organizations using zero data retention for Claude Code, the HIPAA-ready configuration, or customer-managed encryption keys can't get unified Claude yet, so the kit doesn't apply to them.